**Is there a way to get a copy of my Claude conversations? I'm on the free tier, so I assume it's paid-only.**

It isn't limited to paying users. Individual Claude accounts on the Free, Pro, Max, and Ultra plans can all run a data export, which is a downloadable copy of your conversation data and the user data for your account. You request it from Settings > Privacy on the Claude web app or in Claude Desktop, and a download link arrives by email. Team and Enterprise plans work differently: members there can export their own data only after an organization Owner or Primary Owner turns that ability on.